A script or an MCP (Model Context Protocol) server can still open `.env` even though an organization's Claude Code deny list contains `Read(./.env)`, if such `Read` rules are the only control in place. The same is true of `Read(./.env.*)` and `Read(./secrets/**)` delivered through server-managed settings on Claude for Teams or Claude for Enterprise. For the MCP part of this gap, the control that restricts which servers developers can run is a managed MCP allowlist.